**Does order matter in the `roles` list? I put the admin rule last on our self-hosted Claude Managed Agents server, and I assumed the first match wins.**

The highest matching role wins, so position in the list doesn't decide it. In an `auth.issuers` entry, `roles` is a list of pairs that each map a `group` to a `role`, which is `admin`, `developer`, or `user`.

```yaml
roles:
  - group: "staff"
    role: user
  - group: "eng-*"
    role: developer
  - group: "ops-tier?"
    role: admin
```

A group value matches exactly, or as a pattern where `*` covers any run of characters and `?` covers a single character. Here `eng-*` matches `eng-search`, and `ops-tier?` matches `ops-tier1` but not `ops-tier10`. Someone in both `staff` and `ops-tier1` becomes `admin`.